**Q: I've been branching on the HTTP status alone for Claude Tag detach failures, but I'd like finer handling. Where in the response does a code like `claude_tag_writes_not_enabled` show up?**

It appears in the response body as the value of `error.details.error_code`. For the beta Detach Bundle endpoint in the Claude API, that field carries the endpoint's specific codes: `api_key_scope_missing`, `claude_tag_writes_not_enabled`, `compliance_configuration_restricted` and `organization_level_scoped_api_key_required`. All four come with HTTP 403, so branching on this field is how you separate them. Keep a fallback branch as well, since Detach Bundle, like any method of the API, can also return the general HTTP errors.